**Q: What does my plugin see if it calls `$.telemetry` on a Claude Code build that doesn't have the telemetry mod?**

One of two things, depending on the engine. Where Claude Code's `telemetry` mod is absent, a plugin may find no such noun at all, meaning `$` has no `telemetry` member to call. On an engine that has a `$.telemetry` noun of its own, the noun is there, but its calls queue nothing. Both outcomes mean the same thing: "no analytics here". This situation arises because the CLI seats the mod only on builds whose own analytics are on, so on other builds calls such as `$.telemetry.log` and `$.telemetry.mark` have no mod hooks to queue their rows.